**Which environment variables should I set for EFS storage requests from an SDK?**

*We use the Go SDK, and a teammate uses the `ant` CLI. What environment do we need before calling the Admin API to set up customer-owned storage for Enterprise Frontier Safeguards?*

Both of you need the same two changes: put an access token with the `org:admin` scope in `ANTHROPIC_AUTH_TOKEN`, and remove `ANTHROPIC_API_KEY` from the environment.

```bash
export ANTHROPIC_AUTH_TOKEN="<your org:admin access token>"
unset ANTHROPIC_API_KEY
```

That setup covers the `ant` CLI and the Python, TypeScript, C#, Go, Java, PHP, Ruby and Rust SDKs. Don't skip the second line, because an API key left in place gets sent instead of the token. The token's account must have the admin role. Enterprise Frontier Safeguards (EFS) is in beta.